Picture a team that has evaluated Anthropic's managed programmatic tool calling on the Claude API, found that it doesn't meet their requirements, and still considers security critical. They want Claude to keep invoking tools from scripts, so they host a sandboxed container themselves and restrict it, for example by denying outbound network access. Claude's code then runs inside that container on their infrastructure. The name for this design is self-managed sandboxed execution.